The Change Playbook of the ad-manager skill in Anthropic's small-business plugin has two rules for how money appears in an approval block, the summary an owner sees before an ad change. The first is absolute dollars always: a percentage may sit beside the dollar amount but never replace it. The second is monthly rather than daily figures. Ad platforms speak in daily budgets while owners think in monthly bills, so Claude is told to convert, and to show both numbers when they differ meaningfully.